Getting an OAuth access token and keeping it fresh is the developer's own job when a Claude Messages API request connects to an authenticated remote Model Context Protocol (MCP) server through the beta MCP connector. The application acquires the token, renews it, and includes it in the server's definition within the `mcp_servers` array. It goes beside `type`, `url` and `name`, written as `"authorization_token": "YOUR_TOKEN"`.